The host mcp.fxmacrodata.com is the address that the FXMacroData plugin connects to once it is added to Claude from the Claude marketplace. That link is made by a connector bundled with the plugin. The connector's name is written Fxmacrodata, with only the first letter capitalised, which distinguishes it from the plugin name FXMacroData and from the all-lowercase fxmacrodata skill.